**Case `q17` makes one tool call. What exactly should its trace file contain for the built-in hillclimb adapter?**

Write it to `traces/q17.json`, following the `traces/<id>.json` pattern. The built-in adapter of the hillclimb report tooling reads that file directly as a `Turn[]` list, meaning a JSON array of transcript turns in order. The tool call gets one entry and its result gets a second one:

```json
[
  {"role": "user", "content": "What is 17 * 23?"},
  {"role": "tool_call", "name": "calculator", "content": "{\"expr\": \"17 * 23\"}"},
  {"role": "tool_result", "content": "391"},
  {"role": "assistant", "content": "The answer is **391**."}
]
```

The call has the form `{role: "tool_call", name, content}` and the result has the form `{role: "tool_result", content}`. Further tool calls follow the same two-entry pattern.